# Worked Example: A Language Menu in a Cooking App Built on Claude

A cooking app calls Claude Opus 5.6 through the Messages API with the Python SDK. Its first release serves one market, so the language is fixed in the `system` parameter, which holds the system prompt:

```python
import anthropic

client = anthropic.Anthropic()

message = client.messages.create(
    model="claude-opus-5-6",
    max_tokens=1024,
    system="Always respond in French, regardless of the language the user writes in.",
    messages=[{"role": "user", "content": "How do I reset my password?"}],
)

print(message.content)
```

The account question arrives in English, and the instruction directs the model to answer in French.

The second release adds a settings menu where each user picks a language. The app now knows the choice at runtime, so it interpolates that value into the system prompt and does not leave Claude to infer a language from whatever the user typed:

```python
def ask(question, chosen_language):
    return client.messages.create(
        model="claude-opus-5-6",
        max_tokens=1024,
        system=(
            f"Always respond in {chosen_language}, regardless of the language "
            "the user writes in. Use idiomatic speech as if it were a native speaker."
        ),
        messages=[{"role": "user", "content": question}],
    )

print(ask("How long should lentils simmer?", "Hindi").content)
```

Claude is able to detect a target language automatically, but stating the wanted input and output languages makes results more reliable. The added sentence asking for "idiomatic speech as if it were a native speaker" is a prompt for better fluency.

Two more practices shape the release. Text that the app submits, such as stored Hindi recipes, goes in its native script rather than in transliteration, which gives optimal results. The team also considers cultural and regional context for each audience, since communicating well often takes more than translating the words.